**Does the Claude API add anything to my prompt when thinking is on?**

*I like knowing exactly what goes into each request. With thinking active on the Claude API, is my own prompt the only instruction text involved?*

There is one addition: whenever thinking is active, the Claude API supplies a system prompt that supports it. Thinking is the feature that lets Claude reason through a problem before giving its answer. You don't write that supporting system prompt yourself, because the API adds it. Keep it in mind when you examine token usage for requests that use thinking, since the text you sent isn't the only prompt text present while the feature is active.